**Q: Our team uses Claude Models on Google Cloud, the Anthropic managed offering. How do I get the `ant` CLI talking to it, and will I be refreshing tokens by hand all day?**

You sign in with Google once and tell `ant` which project and workspace to use. The workspace ID starts with `wrkspc_`:

```sh
gcloud auth application-default login

export ANTHROPIC_GOOGLE_CLOUD_PROJECT=my-project
export ANTHROPIC_GOOGLE_CLOUD_WORKSPACE_ID=wrkspc_...
ant models list
```

From then on, the Claude Platform CLI sends its requests through the Google Cloud gateway. Manual refreshing isn't needed, because `ant` keeps the Google access token fresh itself. One thing can get in the way: an API key, an auth token or a profile named with `--profile` takes precedence over the Google settings. Run `ant auth status` to see which credentials are in use.